**Advisor guidance in Claude Code is not binding**

The advisor, a deprecated Claude Code tool that returns guidance from a second model, carries weight without being final. Claude, as a supported main model (Fable, Opus 4.6 or later, Sonnet 4.6 or later, Haiku 4.5, or Haiku 5.5), generally follows what the advisor recommends. It adapts when its own evidence contradicts a specific claim. If a recommended step fails when tried, or the contents of a file contradict the advice, Claude surfaces the conflict instead of following the guidance unconditionally.